The caching minimum of a Claude model is the prompt length below which prompt caching stores nothing. It takes one of four values: 512, 1,024, 2,048 or 4,096 tokens. A model keeps the same value wherever it is available on the Claude API, Claude Platform on AWS, Claude Models on Google Cloud (Google managed) and Claude in Microsoft Foundry. Amazon Bedrock (`bedrock-mantle`) is run by AWS, and its minimums, failure behavior and usage field names are found in the Bedrock prompt caching documentation.